**Q: I saw "40% lower food costs" in the Montgomery County Food Bank story about Claude. That's one partner agency's savings, not the food bank's whole budget, correct?**

Correct. The figure applies to a single large partner agency, the first one to buy through the food bank. The sourcing team had noticed that many partner agencies still bought supplemental food from grocery stores at retail margins. It walked one agency through Claude in Excel to see what it bought, where and at what price, then compared those prices with the at-cost rates the food bank gets from retail partners. The food bank reported that the agency moved all of its food buying to the food bank and spent 40% less.